Block's security guardrails for AI work often run without a model being involved at all. Bradley Axen, Block's Head of AI Capabilities, told Anthropic in an interview published October 8, 2026 that the company tries to get as much as possible out of the model loop. Many guardrails are cheap, efficient checks built into the interfaces people use to do their work. "Sometimes it's even a regex," he said, adding that smaller classifiers are increasingly part of the picture.